The primary objective in a protocol drafted with Anthropic's clinical-trial-protocol skill (anthropics/healthcare repository) is stated as a clear hypothesis. The skill's example reads "To evaluate the efficacy of [intervention] compared to [control] in [population]". The matching primary endpoint must be specific, measurable, clinically meaningful and regulatory-acceptable. Claude justifies it by citing similar trials, FDA guidance gathered in the skill's Step 1 research, and clinical meaningfulness.